A `model_binding_mismatch` means that a Claude API conversation was routed to a model unable to read the `thinking` blocks that it carries. It concerns preserved thinking, which on models including Claude Mythos 5.2 and Opus 5.5+ records in each block's `signature` the model that produced it. A preserved-thinking migration report does not put these losses in its "Causes found" table. They go under "Reasoning lost by routing", which names the affected turns and the recommended routing decision.